**Giving Claude Cowork the files for a debrief brief**

To write a brief for a hiring panel, Claude Cowork needs the interviewers' feedback and the standards for the role. Drag the interview plan, the competency rubric and either the scorecard export or pasted feedback into a single folder on your computer, then point Cowork at that location. It becomes both the place Cowork reads from and the place where the brief is saved, and it's known as the working folder.